A product manager at a small software firm wants a conference talk built on things people actually shipped, to show her team before their next planning week. She has little patience for talks that stay abstract, and she wants examples of different kinds, since her team does both product work and client work.

The Code with Claude London session "When code is a commodity, what actually matters in product development" fits that request. Its description says it covers three real builds. The first is a SaaS product, meaning software delivered as an online service, built in 10 days. The second is a multi-city community built on MCP integrations. The third is an enterprise advisory pipeline. One session therefore gives her a fast product launch, a community spread across several cities, and an advisory pipeline for enterprises to discuss with the team.